New claude.ai chats and new project threads can start without a connector (an MCP server connected to your account) because you turned it off inside one cloud thread. That change removes the connector from the thread and becomes the default for your account until you switch it back on. The control is found by opening a running cloud thread of a Claude project at claude.ai/code, clicking **+** next to the message box, and choosing **Connectors**, which lists what the thread has. Projects are a public beta on Pro, Max, Ultra, Team, and Enterprise plans.